The `workflows` setting is the on and off switch for dynamic workflows in Claude Managed Agents. It sits inside the agent's `multiagent` block. Dynamic workflows is the beta feature that lets an agent write a workflow, a program that runs many agents and combines their results, and then start runs of it. The C# and Go SDKs capitalize both names: the setting is `Workflows` and the block that holds it is `Multiagent`.